"I already chat with Claude every day," says Leon, a high school band director, to a colleague. "Why would I need a second thing from the same company?"

The difference between the Claude app and Claude Duet, Anthropic's proactive agent in research preview, lies in who starts. The Claude app waits for the user to open a chat, and the user then works on something alongside Claude. Claude Duet comes to the user. It tells them what needs their attention each morning, takes tasks handed to it by message, and reaches out when a task is done or needs approval. When Leon wants to sit down and shape a concert program together with Claude, the Claude app matches that way of working. When he wants to hand off a task and hear back once it is finished, Claude Duet is the one that works that way.